`anthropic-skills` is a reserved name in Claude Code, and so is every name that begins with the prefix `anthropic-skills:`. These names belong to synced skills, which Claude Code downloads from a user's claude.ai account. Anthropic's `pdf` skill, for example, has the full name `/anthropic-skills:pdf`. A skill, custom command, or saved workflow that takes one of the reserved names outside a plugin doesn't load. Claude Code then shows a startup notice that names the first item to rename or edit.